**Conditions too weak for a federation rule**

Three kinds of condition are not enough to define which JWTs a Claude API federation rule accepts: an `audience` value alone, a subject prefix that is only a wildcard like `*`, and an `iss` claim identical to the issuer's `issuer_url`. The rule needs a real `subject_prefix`, a `claims` map or a `condition`, and one of the three is the minimum. Where several matchers are filled in, the verified JWT must pass all of them. These fields make up the `match` parameter of the beta endpoint `POST /v1/organizations/federation_rules`.